**Q: My AI-generated Claude Code agent is close but not quite there. What's the recommended way to improve it?**

The AI-Assisted Agent Generation Template in the plugin-dev plugin (anthropics/claude-plugins-official) prescribes a short sequence for a generated agent that needs improvement. Identify what is missing or wrong, manually edit the agent file, re-validate it, and test again. While editing, the template says to focus on four areas: better-named trigger scenarios in the `description:` frontmatter field and in the "When to invoke" part of the body, a more specific system prompt, clearer process steps, and a better output format definition. The template's structure check, used for validating generated agents, is this script:

```bash
./scripts/validate-agent.sh agents/your-agent.md
```